Tray.ai, the workflow automation plugin listed in the Claude marketplace, provides three oversight features according to its listing: centralized management, audit trails and governance controls. The listing states that these give a team visibility and oversight across all automations. Governance also appears in the plugin's tagline, "Automate 700+ apps & workflows with governance".